**Where's the setting to plug in our own misuse detector?**

*I've clicked through the whole Claude Console after enabling Enterprise Frontier Safeguards. I trained a small model that flags abusive prompts and want EFS to run it next to Anthropic's checks.*

You won't find one, because Enterprise Frontier Safeguards (EFS, currently in beta) doesn't let you add your own classifiers. The checking of your traffic is done by Anthropic's automated safety monitoring, a set of automated systems that look for patterns of misuse across many requests. With EFS, those systems analyze data stored in your cloud account. Your organization's part comes afterward: people on your team review any findings that the monitoring produces.